### Wildcards in Managed Agents domain lists

*Need everything under our domain reachable by `web_search`. Is `*.example.com` the right syntax in Claude Managed Agents?*

Drop the asterisk. Wildcards are not accepted in `allowed_domains` or `blocked_domains`, and you don't need one: an entry covers itself and all of its subdomains. Listing `example.com` takes in `docs.example.com` and `www.example.com`, since `www.` is an ordinary subdomain.

```json
{
  "type": "web_search",
  "name": "web_search",
  "enabled": true,
  "allowed_domains": ["example.com"]
}
```

The coverage runs downward only. An entry of `docs.example.com` does not include its parent `example.com` or its sibling `api.example.com`. To cover two siblings, list both of them or list the bare parent domain. The `web_fetch` tool's lists follow the same rule.